A regional insurer runs its claims assistant on a self-hosted Claude Managed Agents server. The platform team wants to stop agents from launching large batches of other agents while it reviews capacity, and an engineer proposes switching that ability off for the whole server.

The switch is `workflows.enabled`, with the environment variable `CMA_WORKFLOWS__ENABLED`. It decides whether agents can start dynamic workflow runs, which are runs that start multiple agents. The default is `true`, so the ability is on in a server that never set the key.

Setting it to `false` in the server's YAML settings file has a side effect beyond blocking new runs: agents that have workflows then can't start sessions. If the claims assistant is one of those agents, it would stop opening sessions altogether. The team should check which agents have workflows before making the change and restarting the servers.